Rendering a 3D product preview takes minutes, so a furniture-configurator developer raised the tool call timeout to six minutes. How long should the tokens that the agent sends with those calls last?

On a self-hosted Claude Managed Agents server, `agent_identity.token_lifetime` (environment variable `CMA_AGENT_IDENTITY__TOKEN_LIFETIME`) is the time between an agent token's `iat` claim and its `exp` claim. The default is `5m`, but the allowed range depends on another setting. The minimum is `limits.mcp_call_timeout` plus `1m`, and the maximum is `15m`.

With a six-minute timeout, the floor becomes seven minutes, so `5m` falls below it. Any value from `7m` to `15m` fits.

Keep in mind that an agent token already sent stays valid until its `exp`. Shortening the lifetime later doesn't cut short the tokens that are already out.